Developers who want to see how each change in a release affects their code can compare before-and-after snippets, and Anthropic provides them for every change in the migration guide for Python SDK 1.0. Reviewing them ahead of time matters because version 1.0 of Anthropic's Python SDK is a breaking release, and Anthropic's advice is to "check before you upgrade." The breaking changes range from removed parameters on Messages methods to a new error in `AnthropicBedrock`.